# Pull request: alerting for the Amazon S3 Case bucket

**Summary.** This change adds alerts for Enterprise Frontier Safeguards (beta). Anthropic writes Safety Cases, which ask us to investigate a set of messages, to `review-cases/`, and writes Safety Notice files to `review-notices/`. Nothing here modifies the Case bucket itself.

**What is added**

- AWS CloudTrail data events for the two prefixes.
- An Amazon EventBridge rule that matches `PutObject` and `CompleteMultipartUpload`.
- A handler that opens the matched file before alerting.

**What was dropped from the first draft**

The first draft changed the bucket's own notification settings. Anthropic doesn't recommend that route, and the setup file we deployed asks us to leave the bucket's configuration alone afterward, with one exception: setting `ReviewExpiryDays`. That CloudFormation setting (`review_expiry_days` in Terraform) keeps Safety Cases, Safety Notices and responses past the 2,555-day default. It also sets how long such a file stays as a noncurrent version after it expires or is replaced or deleted: up to that many days. This PR leaves it unchanged.

**Alternative considered**

A recurring job could list both prefixes with `ListObjectsV2`, compare the result with the previous run, and alert on each new object. That approach also needs no bucket change. We chose matching writes instead.

**For the reviewer to check**

Anthropic can overwrite a Safety Case file, for instance on closing, so the rule can fire repeatedly for one key. The handler decides from the file's contents:

```python
def needs_investigation(case: dict) -> bool:
    return case["status"]["type"] == "open"
```

The handler only reads. It must not edit or relocate a case file, or delete an open one, because Anthropic updates that file where it is and skips writing a closed version if no valid file is found.